The label `cma-server.session` identifies the container that belongs to a session in self-hosted Claude Managed Agents on Docker Compose. Filter on it with the session's ID:

```bash
docker ps --filter label=cma-server.session=<session-id>
```

Be aware that `docker stop` on the container you find both stops and removes it. The session's volume is located separately: it appears in the output of `docker system df -v` under the name `<project>-ws-<session-id>`.